SEP-2640, the Skills Extension of the Model Context Protocol (MCP) created on 2026-04-23, gives compatibility as its second reason for removing skill archives. Archives were a second encoding of content the protocol could already express, so hosts would have had to support both forms to be certain of reading any Agent Skill. A skill offered only as an archive would have been unreadable to a host that implemented individual-file reads alone. With a single retrieval form, any conforming host can read any conforming skill.